Mei, a data engineer at an agricultural cooperative, has a folder of skills that she wants available inside her agent's session. Before writing code, she checks which forms the API accepts for pointing at such a folder and which forms it sends back.

Claude Managed Agents on Amazon Bedrock calls this a sandbox skill: a folder of skills for the session's sandbox. There are two variants on each side:

```
BetaManagedAgentsSandboxSkillParams = BetaManagedAgentsSandboxPathSkillParams or BetaManagedAgentsS3MountSkillParams
BetaManagedAgentsSandboxSkill = BetaManagedAgentsSandboxPathSkill or BetaManagedAgentsS3MountSkill
```

`BetaManagedAgentsSandboxSkillParams` is the parameter type, so Mei picks either the sandbox path variant or the S3 mount variant when she supplies the folder. `BetaManagedAgentsSandboxSkill` is the form returned in API responses, and her parsing code should handle both `BetaManagedAgentsSandboxPathSkill` and `BetaManagedAgentsS3MountSkill`.